**Q: Is there an example of a solo founder who leans on Claude Cowork and teaches it to others?**

Pat Miller is one. He runs Small Business Owners Community, a nationwide group for solopreneurs (people who run a business on their own) and a daily podcast. Miller says the podcast could not exist without Claude Cowork handling production. He also teaches Claude to other solo founders. Lina Ochman, Anthropic's Head of U.S. SMB, cited him in her September 10, 2026 article on the Claude SMB Tour, Anthropic's workshop series for small businesses, when describing owners who teach other small businesses.